**Can I stop my Managed Agents agent from browsing random sites without turning off web access completely?**

Yes. In Claude Managed Agents (beta, header `managed-agents-2026-04-01`), the built-in tools come from the `agent_toolset_20260401` toolset, and its `configs` array holds per-tool settings. The entries for `web_search` and `web_fetch` take more than `enabled`. They also accept domain lists, which control the sites the web tools can reach, a cap that limits how much content gets fetched, and a search location that localizes search results. You can therefore leave both tools on and narrow their scope. One platform caveat applies: on Amazon Bedrock, the web fetch and web search tools are not available at all.